**Could Claude end up sending our requests to some other company's MCP tunnel? Who's accountable for preventing that in Claude Enterprise?**

Anthropic is. Sending Claude's requests only to tunnels that your organization owns is one of its three tasks in the shared responsibility model. The other two are restricting tunnel access so that only Anthropic can send requests, and validating your server certificate against your certificate authority (CA) before sending requests to your proxy.

The access restriction has a limit. It stops callers on the internet, but a system between Anthropic and your proxy can still send its own requests to the proxy. Each MCP server must authenticate its callers, and requiring OAuth on those servers falls on your organization's side.